**Q: We run a long agent session that touches a huge variety of tools, and compaction just started failing with a 400 on the Claude Messages API. Is there some ceiling related to tools?**

There is one. A `compaction` block can record only so many distinct tools. When the conversation references more distinct tools than the block can record, the Claude Messages API returns HTTP 400 with `error_code: "compaction_too_many_tool_references"`. The condition counts distinct tools that the conversation references. Check the `error_code` to confirm that this is your case, because other compaction errors, such as `compaction_tool_changes_mismatch`, also use status 400. The `details` object is `CompactionTooManyToolReferencesErrorDetails`, which repeats the same code.